# Troubleshooting a first run of a Claude Agent SDK agent

This entry covers the quickstart agent for the Claude Agent SDK (Python or TypeScript), a script that is asked to review `utils.py` for crashing bugs and fix them.

**What does a good run look like?** The agent prints its reasoning and every tool it calls, then finishes with `Done: success`. The word `success` is the `subtype` of the result message. Along the way it has read `utils.py`, spotted the division by zero in `calculate_average([])` and the TypeError in `get_user_name(None)`, and edited the file to add error handling.

**Which command starts the script?** That depends on the language and setup:

| Setup | Command |
| - | - |
| TypeScript | `npx tsx agent.ts` |
| TypeScript in an existing CommonJS project, with the script named `agent.mts` | `npx tsx agent.mts` |
| Python with uv | `uv run agent.py` |
| Python with pip, virtual environment activated | `python agent.py` |

**The run shows `Not logged in` or `Invalid API key`.** These are authentication errors. Confirm that the `ANTHROPIC_API_KEY` environment variable is set in the shell where you launch the agent. A key that exists only in a `.env` file is not picked up, because the SDK does not load `.env` files automatically. On macOS or Linux, set the variable like this:

```bash
export ANTHROPIC_API_KEY=your-api-key
```

**The terminal fills with raw objects.** This happens when the script prints every message from `query`, the function that creates the agent's loop, without filtering. The unfiltered stream contains raw message objects, among them system initialization and internal state. That detail is useful while you debug. For everyday runs it is noisy, so print only Claude's text, the tool names and the final result.